How should a test request look when the goal is to count where a harness breaks preserved thinking, the Claude API check that ties each `thinking` block to the conversation before it? It names the target model, goes to `POST /v1/messages`, and sends the complete history in `messages` with every thinking block exactly as it was returned. The beta header `anthropic-beta: thinking-binding-controls-2026-08-01` accompanies it, and the behavior is set explicitly in the thinking configuration:

```json
{"thinking": {"type": "adaptive", "block_binding": {"prefix_mismatch_behavior": "drop_block"}}}
```